**Entering an ID on the "Enter model name" screen in Claude for Outlook**

The "Enter model name" screen of the Claude for M365 add-in lets a gateway user type a model ID. In Outlook, that ID must belong to a model that Outlook supports (Claude Opus 4.7 or later, or Claude Sonnet 5 or later) and that the gateway serves. The example that Outlook displays on the screen is a supported model. Connecting successfully proves little here, because a model that Outlook doesn't support, such as Claude Sonnet 4.6, is enough to connect.